**Finding setup mistakes before the clock starts**

An attendee of the Python Claude Agent SDK workshop (`anthropics/agent-sdk-workshop`) might have the wrong version of Python, might not have supplied a key, or might have edited the template file `.env.example` instead of the working file `.env`. Since the exercises are timed, such errors are best discovered ahead of them. The repository includes a script for exactly that purpose:

```bash
./workshop check
```